Async middleware in the Anthropic Python SDK is the only kind of middleware that the `AsyncAnthropic` client accepts; a synchronous function does not work there. Middleware is code that runs before a request is sent and after its response is received. The async form is declared with `async def` and awaits the forwarding call. For annotations, it uses `AsyncCallNext` and `AsyncAPIResponse`.

```python
async def logging_middleware(request, call_next):
    print(f"-> {request.method} {request.url}")
    response = await call_next(request)
    print(f"<- {response.status_code}")
    return response
```